Lin teaches a workshop on writing skills and wants to show students, on one slide, how a winning run and a losing run unfolded. Full transcripts are too long to project.

The skill-creator plugin in anthropics/claude-plugins-official offers a compact version in `analysis.json`, the post-hoc analyzer's output. Its `transcript_insights` object contains two strings, `winner_execution_pattern` and `loser_execution_pattern`, which summarize the sequence of steps in the winning run and the losing run. In the schema's sample they are written as arrow chains:

```json
"transcript_insights": {
  "winner_execution_pattern": "Read skill -> Followed 5-step process -> Used validation script",
  "loser_execution_pattern": "Read skill -> Unclear on approach -> Tried 3 different methods"
}
```

Both sample runs begin by reading the skill and diverge at the second step. Lin copies the two strings from her own file and places one above the other.